A teacher requesting a lesson is normally meant to answer questions from Claude just once. That single round of structured questions holds up to 2 clarifying questions plus a separate choice between a full packet and a quick draft, so it can carry three items in all. If Claude has nothing to clarify, the packet-or-draft choice goes out by itself. One condition justifies asking again: the replies have left it unclear what the lesson teaches. Anthropic's `k12-lesson-plan-creation` skill, in the anthropics/k12-teacher-skills repository, sets this rule and calls the packet-or-draft choice the draft offer.